Priya is a knowledge lawyer who writes her own automation for her firm's associates. She has drafted a new one for brief writing and wants a structured way to judge its design before passing it around. The legal-builder-hub plugin in Anthropic's anthropics/claude-for-legal repository offers a command that evaluates a skill:

```
/legal-builder-hub:skills-qa
```

It runs the Legal Skill Design Framework on the skill. That framework covers nine design parameters, three failure modes and a trust-surface check. The command suits Priya's way of working: the plugin's cold-start interview calls people who write their own skills "builders," and its starter pack for builders is the raw registries of community skills plus the skills-qa framework, because they will build and validate their own.